Reconciling internal records for January 2025 against Anthropic billing starts with fetching costs from January 1 to January 31, split by workspace as well as by description. With a Console Admin API key stored in `ANTHROPIC_ADMIN_KEY`, cURL does it like this:

```bash
curl "https://api.anthropic.com/v1/organizations/cost_report?starting_at=2025-01-01T00:00:00Z&ending_at=2025-01-31T00:00:00Z&group_by[]=workspace_id&group_by[]=description" \
  -H "anthropic-version: 2026-10-21" \
  -H "x-api-key: $ANTHROPIC_ADMIN_KEY"
```

The path in that URL is the Cost API, part of the legacy Usage and Cost API. It works for Claude Console organizations and is not available to Claude Enterprise organizations.